No special flag on a tool definition makes it able to run in the background. A developer tells a Claude Managed Agents (beta) agent what a tool is called, what it does and which inputs it takes, and that description serves async tools as it stands. Those pieces are the `name`, `description` and `input_schema` keys of an object whose `type` is `"custom"`, passed in `tools` through the Python SDK:

```python
from anthropic import Anthropic

client = Anthropic()

agent = client.beta.agents.create(
    name="Release Agent",
    model="claude-opus-5-6",
    tools=[
        {
            "type": "custom",
            "name": "deploy",
            "description": "Deploy a Git branch to staging",
            "input_schema": {
                "type": "object",
                "properties": {
                    "branch": {"type": "string", "description": "Branch name"},
                },
                "required": ["branch"],
            },
        },
    ],
)
print(agent.id)
```